**Q: My company uses Claude through Google Cloud, the Anthropic managed option. I'd like to list our skills from the command line, but I can't work out where the workspace ID is meant to go. A header?**

On Google Cloud (Anthropic managed), the List Skills request carries the workspace ID in the URL path, next to the project. Authentication uses an access token printed by `gcloud`:

```bash
curl https://claude.googleapis.com/v1/projects/$ANTHROPIC_GOOGLE_CLOUD_PROJECT/locations/global/workspaces/$ANTHROPIC_GOOGLE_CLOUD_WORKSPACE_ID/invoke/v1/skills \
    -H 'anthropic-version: 2026-10-21' \
    -H "Authorization: Bearer $(gcloud auth application-default print-access-token)"
```

Set `ANTHROPIC_GOOGLE_CLOUD_PROJECT` and `ANTHROPIC_GOOGLE_CLOUD_WORKSPACE_ID` before running it. The host is `claude.googleapis.com`, the location segment is `global`, and the path ends in `/invoke/v1/skills`. The shell runs the `gcloud` command first and inserts its output as the bearer token.